**Do I need different parameters for usage and for cost?**

*I built a spend breakdown by project on the cost endpoint of the Usage and Cost Analytics API. I figured tags and projects were a billing thing, so the usage endpoint wouldn't know about them. Right?*

No, the usage endpoint supports them as well. The usage endpoint and the cost endpoint take the same parameters for grouping and filtering by project and by project tag, so forms like these work on either one:

```
group_by[]=claude_project_id
group_by[]=tags.claude_project[cost_code]
claude_project_ids[]=claude_proj_...
tags[claude_project][cost_code][]=CC-4410
```

Reporting by project and project tag is in beta, and its beta header is `analytics-usage-cost-2026-08-24`. Keep in mind that the last form, the tag filter, places its key and value in the URL, where request logs can record them.